**Q: What's Branch C in the `smb-onboard` example?**

Branch C is a scenario in the happy-path example file of `smb-onboard`, the onboarding skill of Anthropic's Small Business plugin (GitHub repository anthropics/knowledge-work-plugins). It covers an owner whose tool has no native connector but can be connected through Zapier. The illustration uses a made-up owner, Priya, who runs a two-truck HVAC repair company and is in her first session. Her main headache is scheduling overload: she can't tell which jobs are open until she reaches the shop. Her field-service tool is ServiceTrade, which the example presents as lacking a native connector while being available on Zapier.